**When outside counsel replies with news of a hearing or filing, will /oc-status add it to the matter's history file for me?**

It won't. The `/oc-status` skill in Anthropic's claude-for-legal repository, part of the litigation-legal plugin, reads each matter's `history.md` to learn about recent events when drafting the status email, but it never modifies that file. If the outside firm's response brings up new events, you log them with a separate command, replacing `[slug]` with the matter's identifier:

```
/matter-update [slug]
```

For `/oc-status`, `history.md` is read-only context.